Kenji, a mobile developer, spent weeks tuning a `code-reviewer` file in `.claude/agents/`. He is now running an agent team in Claude Code and has started retyping the reviewer's role by hand for one of the teammates.

His existing file is a subagent definition: YAML frontmatter plus a system prompt describing a specialized assistant. Claude Code can reuse such a definition for an agent team teammate. Kenji names the subagent type when he asks Claude to spawn the teammate:

```text
Spawn a teammate using the code-reviewer subagent type to review the checkout screen
```

Claude Code then applies parts of that definition to the teammate. The teammate doesn't necessarily get all of it. Which subagent scopes are eligible and which parts of the definition carry over depend on the display mode in use, so Kenji shouldn't assume every field in his file takes effect.